More than about 150 open deals is one of three conditions under which Claude may recommend that an owner look at a real CRM such as HubSpot. The other two are more than one person having to edit simultaneously and requests for reports the sheet cannot produce. Even then Claude raises it a single time, because owners who chose not to have a CRM have usually had a reason, and repeating the advice becomes nagging. The rule governs upgrades from the lightweight CRM in crm-autopilot, a skill in Anthropic's Small Business plugin.